After keep-tail compaction on the Claude API (beta), the next request has a fixed order. The compaction block, which is the summary returned for the older turns, comes first. The kept recent turns follow it, and the new `user` message comes last. In Python, with `summary` as the compaction response, `recent` as the kept messages and `question` as the new input:

```python
history = [{"role": "assistant", "content": summary.content}, *recent]
history.append({"role": "user", "content": question})
```